**Same code for one round of tool calls or many**

A request to a Claude agent may be finished after a single round of tool execution, or it may take more rounds. Which happens depends on the way `claude-opus-5-6` chooses to divide the task. A developer on the Claude API can leave that number unknown, since the program checks each response to see whether it still asks for a tool and repeats if it does. The structure that provides this is the agentic loop, and in Python its check reads `while response.stop_reason == "tool_use":`.